**I committed `requiredMinimumVersion` to our repo's `.claude/settings.json`, but old Claude Code builds still start and there's no error. Is it a bug?**

That's the expected behavior. `requiredMinimumVersion` (the oldest version allowed to start) and `requiredMaximumVersion` (the newest) are honored only in managed settings, meaning the configuration your organization deploys. In a project, user or local file, Claude Code skips them and prints no warning.

After moving the key, check the value too. Both keys expect a string with a three-part version number, like `"2.1.285"` or `"2.1.345"`, and a value that isn't a valid version is ignored. Neither is set by default, so until a valid value is in managed settings there is no floor and no ceiling. Both need Claude Code v2.1.163 or later.